Devon, a freelance web developer, has connected many MCP (Model Context Protocol) servers to Claude Code and has been removing the ones he isn't using, afraid their tool definitions will crowd out his conversation.

On current models that chore is mostly unnecessary. Claude Code has MCP tool search enabled by default: tools are deferred and discovered on demand, so only tool names and server instructions load at session start. It uses tool search on Claude Opus 4, Claude Sonnet 4, Claude Haiku 4.5 and later models. On Google Cloud's Agent Platform, the starting point is Opus 4.5, Sonnet 4.5 and Haiku 4.5.

If Devon switches to an earlier model, Claude Code loads every MCP tool upfront. Setting the environment variable `ENABLE_TOOL_SEARCH=true` doesn't override that, so deferral requires one of the supported models.